Work on approval workflows from Claude is covered by four tools in the Adobe Workfront plugin. Judging by the tool names, approval information comes from `approvals_get_approval_info`, and creating or updating a workflow goes through `approvals_create_or_update_approval_workflow`. An approval based on a template is the job of `approvals_create_approval_from_template`, and removing a stage is the job of `approvals_delete_approval_stage`.